There are two ways to obtain the `claude-api` skill, the Agent Skill with reference material for the Messages API and Claude Managed Agents (beta). Claude Code includes it as a bundled skill that needs no installation. The skill is also open source and lives in the Anthropic skills repository (https://github.com/anthropics/skills), from which any environment that supports Agent Skills can install it:

```bash
npx skills add https://github.com/anthropics/skills --skill claude-api
```